A freelance event planner finds a small ticketing company that offers a link for AI assistants, but the company isn't in Claude's Connectors Directory. She asks whether Claude only works with listed services.

It doesn't. Any third-party connector can be added to Claude as a custom connector as long as she has the URL of its remote Model Context Protocol (MCP) server. The ticketing company's link is what she needs, provided it is that server's address.

The openness comes with a warning. Custom connectors allow connections to unverified services, and Claude can access those services and perform actions within them. Before she adds the ticketing server, she should review Claude's security and privacy guidance for custom connectors. On a Team or Enterprise plan, an Owner adds it for the organization; on Enterprise, so can a member whose custom role includes managing the organization's libraries.